**Reviewing a pull request: the author wrote `client.beta.sessions.events.send` to send a session event from Ruby. Looks natural to me. Approve?**

Ask for one more character first. The Anthropic Ruby SDK method for sending session events is `send_`, with a trailing underscore, so the full path is:

```ruby
client.beta.sessions.events.send_
```

The chain starts at `client`, an `Anthropic::Client`, passes through the `beta` namespace, then `sessions` and `events`, and ends in `send_`. The underscore is part of the method's name. If the author also wants the call connected to your application's OpenTelemetry traces, it should be made inside one of your own spans, such as a `tracer.in_span("summarize_issues") do ... end` block.